Strict handling of permissions and strict handling of foreground services are both called for in an Android app that embeds Zoom meetings for a branded healthcare consult. This requirement belongs to the branded healthcare consult scenario of the Android Meeting SDK skill, which ships inside the partner-built Zoom plugin for Claude in the anthropics/knowledge-work-plugins repository.